# Review of a dependency change: Anthropic.Mcp 1.0.0 in a C# service

A developer on a team that builds with the Anthropic C# SDK opened a pull request with this description:

```text
Use Anthropic.Mcp 1.0.0.
Feature-only release, nothing breaking.
Our Anthropic package is pinned below 13.0.0 and stays as it is.
```

Anthropic.Mcp is a package in the SDK's repository, anthropics/anthropic-sdk-csharp, and MCP in its name is the Model Context Protocol open standard. The reviewer left three comments.

**On the first line.** "The version is right. Anthropic.Mcp 1.0.0 came out on 2026-10-21. Please add that date to the description so that we know which release we reviewed."

**On the second line.** "This is inaccurate. The release did list a feature, support for the new API version 2026-10-21, but it also flagged that very item as a breaking change, the label for a change that existing projects may have to adapt to. Calling it feature-only drops the warning."

**On the third line.** "This blocks the merge. As of 1.0.0, Anthropic.Mcp needs the `Anthropic` package at 13.0.0 or later, and the release marked that requirement as breaking as well. Our pin is under the minimum, so `Anthropic` has to move up in this pull request."

The developer raised the pin and rewrote the description:

```text
Use Anthropic.Mcp 1.0.0 (released 2026-10-21).
Breaking: adds support for API version 2026-10-21.
Breaking: requires Anthropic 13.0.0 or later; pin raised to 13.0.0.
```

The reviewer approved the revised version, since 13.0.0 itself satisfies the minimum.